**What `linked_billing_required` asks of a request**

The Claude API sends `linked_billing_required` with HTTP `403` to an organization that Anthropic has limited to billing customers. Such an organization can't cover requests itself, so under Claude Platform linked billing (beta) each request has to be one that a customer pays for. Either set `bill_to: "user_profile"` in `billing_policy` or authenticate with a customer's access token. Requests that send `billing_policy` need the beta header `user-profiles-billing-2026-10-01`. The fallback of resending with `bill_to: "self"` isn't available to this kind of organization.